Marta maintains an internal lookup tool that Claude calls, and her review process is a spreadsheet where she pastes prompts and types "worked" or "didn't" beside each one. She wants a record that a teammate can read without asking her what happened.

The Claude Cookbook "Tool evaluation" recipe, published September 10, 2025, produces that record. It is Python code built on the `anthropic` SDK with `claude-sonnet-4-6` set as the model, and agents independently run tasks from an evaluation file. Each task entry in the evaluation report lists the Prompt, the Ground Truth Response (the expected answer), the Actual Response, a Correct mark, the Duration in seconds and the Tool Calls. Two written parts follow: the agent's Summary of the steps it took, and its Feedback on the tools. Marta's verdict column corresponds to the Correct mark, and the other fields supply the context her spreadsheet lacked.